The Anthropic Console has a prompt generator that writes prompts automatically. A user describes what they want to achieve, and Claude produces a prompt for that goal by applying prompt engineering techniques, with chain-of-thought reasoning given as one example. Anthropic says the result is meant to be "an effective, precise, and reliable prompt."